# The three kinds of limit in a Claude Desktop usage response

When Claude Desktop asks an LLM gateway for `GET /api/oauth/usage`, the core of the answer is a required list named `limits`. Each entry describes one limit, and its `kind` says which: `session` for a 5-hour limit, `weekly_all` for a weekly limit, and `spend` for a spend limit. A gateway lists only the kinds that it has. For a user who is subject to none, the list is empty:

```json
{"limits": []}
```

The 5-hour and weekly kinds are the simple ones. Their `percent` field, a number from 0 to 100, is the share that the user has consumed.

A spend limit is described in two places. Its entry in `limits` has a `group` that names the period, which is `daily`, `weekly` or `monthly`. Claude Desktop shows just one spend limit, and it picks the entry that has `"is_active": true`. The amounts for that limit are in a separate object, `extra_usage`, whose five fields are all required. The share also comes from there: for `spend`, the app uses `utilization` in place of the entry's `percent`.

```json
{
  "limits": [
    {"kind": "spend", "group": "weekly", "percent": 54,
     "resets_at": "2027-01-11T00:00:00Z", "is_active": true}
  ],
  "extra_usage": {
    "is_enabled": true,
    "monthly_limit": 50000,
    "used_credits": 27140,
    "utilization": 54,
    "currency": "USD"
  }
}
```

This response describes a weekly limit of $500.00 with $271.40 used. Both `monthly_limit` and `used_credits` hold the amount times 100, whatever period `group` names, so a weekly cap still goes in `monthly_limit`.